**Q: I've always kept eval concurrency low to be safe. Is that still the right call when iterating on a Claude app round after round?**

Usually it costs you time. In a hill-climbing loop, where each change is re-scored on a fixed eval, the next round cannot proceed until the pass finishes, so pass duration sets your pace. Keep the runner's concurrency maxed out, up to the rate limit.

That advice has one precondition: retries must back off with jitter, meaning randomized waits between attempts. A hot retry loop, one that fires again without such backoff, is hazardous at full concurrency in a shared-quota environment, because a burst of someone else's traffic turns into zero scores for your cases. Confirm the backoff first, then raise concurrency.